**Q: What kinds of jobs are a good match for having one Claude call plan subtasks and other calls execute them?**

That design is the orchestrator-workers pattern from the Claude Cookbook (December 19, 2024), where an orchestrator LLM plans and worker LLMs execute. It suits complex tasks whose subtasks you can't predict ahead of time. Three signs point toward it:

- The task calls for several distinct approaches or perspectives.
- The best subtasks depend on the specific input.
- You need to compare different strategies or styles.

Marketing copy is the recipe's own example: the orchestrator decides which types of copy are valuable for a given product request. Avoid the pattern for simple single-output tasks, latency-critical work, or subtasks you can define in advance.